An IT administrator wrote an alert for changes to spending caps, but it stayed silent when a developer's Claude Code cap was lifted. Her filter listed only types beginning with `workspace_spend_limit_`.

The Compliance API activity feed (`GET /v1/compliance/activities`) tracks two separate kinds of spend limit under similar names.

Claude Code spend limits:
- `workspace_member_spend_limit_created` (per-member or workspace-default)
- `workspace_member_spend_limit_updated` (per-member amount)
- `workspace_member_spend_limit_deleted` (per-member or workspace-default)

Workspace-level API spend limits:
- `workspace_spend_limit_created`
- `workspace_spend_limit_updated`
- `workspace_spend_limit_deleted`

Her alert watched only the API family. The word `member` marks the Claude Code family, even when the limit is a default for the whole workspace. To catch creations, amount changes and deletions of both kinds, she passes all six types in `activity_types[]`, a filter that cannot be combined with `exclude_activity_types[]`.